With `max_tokens` at 4,096 and no thinking between tool calls, a Claude API request can ask for a thinking budget from 1,024 through 4,095 tokens. A budget of 1,000 is rejected with a 400 error for being too small, and 4,096 is rejected the same way for matching `max_tokens`. When Claude does think between tool calls (interleaving), the upper bound becomes the model's context window, and anything larger also gets a 400. These bounds govern `budget_tokens` in extended thinking, which is deprecated.